**D5 actions in the root-cause-capa 8D**

In the 8D corrective action report drafted by root-cause-capa, a skill in Anthropic's Claude for Manufacturing plugin, D5 holds the corrective actions and D4 holds the ranked causal chains. Every D5 action names the D4 link it breaks on the action's own line, as in "breaks link 2, hardness above nominal, by adding incoming hardness verification". An action that breaks no link, such as a quarantine or a re-inspection, is not a corrective action. It moves to D3 if it is containment, or is labelled "improvement, not corrective action" and left outside D5.